**Q: Our wrapper always attaches the full `tools` list whenever the message history has tool blocks in it, and a code comment says the Claude API demands this. Is that comment stale?**

Yes. Starting February 27, 2025, a Messages API request that included `tool_use` blocks (Claude's tool calls) and `tool_result` blocks (the outputs sent back) was no longer required to provide any `tools`. The comment describes the behavior before that date.

If the wrapper's real goal is to keep Claude from making more calls, note that the same release added a `none` option to the `tool_choice` parameter, which prevented Claude from calling any tools.